Before a new Access Transparency event shows up on an organization's Activity Feed in Anthropic's Compliance API, it has already been written to the organization's transparency log, the beta append-only record of these events. The write happens once the event is eligible for the feed, and serving comes afterward. What gets written is the event's documented fields serialized deterministically, an entry called a leaf.